**When a model needs usage credits that aren't available**

A Claude Code user may be on a model that requires usage credits when those credits are turned off or already used up. From version 2.1.323, Claude Code responds with an options menu that lets the user stop, switch to usage credits, or upgrade. Separately, uploading a `.docx` file as an asset became possible in that release, through the Artifact tool.